**Structured fire risk prompt for Claude**

A structured prompt guides Claude through a satellite image in five numbered steps: residence identification, tree overhang analysis, fire risk assessment, defensible space identification and a fire risk rating. The rating runs from 1 to 4 with defined criteria: Low (no overhanging branches), Moderate (<25% of the roof), High (25-50%) and Severe (>50%). The prompt asks for one sentence per step, with the numerical rating as the final response. Sent with the image through the Claude API, it yields much more accurate and useful assessments than "provide a fire risk score."